The side panel of Claude in Chrome, Anthropic's browser extension, now runs a full Claude Cowork session. As a result, the skills, plugins and connectors that a user has already built are available inside the panel. Nothing has to be set up in the browser for them to appear there.